A contracts manager at a furniture wholesaler is setting up a legal assistant between meetings, and she worries it will race past a question while she hunts for her approval chart. The cold-start-interview skill of the commercial-legal plugin, in the GitHub repository anthropics/claude-for-legal, is written to prevent that. It sorts setup questions into two kinds. Quick ones take a choice of A, B or C, a dollar number, or a yes or no. Others need her to type, describe something or share a document, such as the playbook, the escalation matrix or the seed agreements (recent signed contracts that the plugin reads to find her team's real positions). For those, the skill tells Claude to say "This one needs a typed answer — I'll wait" and not move to the next question until she responds.